`web_fetch` and `web_search` are the web tools in `agent_toolset_20260401`, the built-in toolset of Claude Managed Agents (beta). In the Ruby SDK, each is disabled by its own hash in the toolset entry's `configs` array, made of the tool's `name` and `enabled: false`. That entry can also carry `default_config: {permission_policy: {type: "auto"}}`. Set `enabled` to true only when the job as described needs the web.

```ruby
agent = client.beta.agents.create(
  name: "Offline Analyst",
  model: :"claude-opus-5-6",
  tools: [
    {
      type: "agent_toolset_20260401",
      default_config: {permission_policy: {type: "auto"}},
      configs: [
        {name: "web_fetch", enabled: false},
        {name: "web_search", enabled: false}
      ]
    }
  ]
)
```